**Q: Newbie here. My lead said to "stop using the key" for our Claude scripts now that we can sign in with the `ant` CLI. What exactly do I do, and how will I know it worked?**

There are two steps. First, unset the `ANTHROPIC_API_KEY` environment variable in every place your code runs. This matters because the Claude SDK and the `ant` CLI use that variable whenever it's set, and they then don't look for your CLI sign-in or for Workload Identity Federation. Any environment you miss keeps using the key.

Second, check the result:

```bash
ant auth status
```

The command shows which credential the CLI now uses.